Read access to all content in every workspace comes bundled with the smallest AWS managed policy that can run inference on Claude Platform on AWS. The reason lies in how the policy is built. It starts from `Get*`, `List*` and `CallWithBearerToken`, the same grants that form `AnthropicReadOnlyAccess`. On top of them sit `CreateInference` and `CountTokens`, along with the batch actions `CreateBatchInference`, `CancelBatchInference` and `DeleteBatchInference`. The resulting policy covers synchronous and batch inference and is called `AnthropicInferenceAccess`.